**Exercise with solution: upgrading a ticket router to Claude Opus 5.6**

*Problem.* A helpdesk sorts short incoming tickets into queues using an earlier Claude model on the Claude API. Every request forces a call to a routing tool and sets sampling parameters, which are the settings that influence how the model picks its output tokens. A colleague proposes changing the model string to `claude-opus-5-6` and deploying.

1. What should be settled before any code changes?
2. What in the request could fail?
3. Is it enough to check the settings named above?

*Solution 1.* The team should first decide whether the model fits. A model choice weighs cost, speed, and capabilities against each other. Claude Opus 5.6 costs $4 per million input tokens and $20 per million output tokens with moderate comparative latency, while Claude Sonnet 5.6 costs $2 and $10 and is rated fast. The guide at https://platform.claude.com/docs/en/about-claude/models/choosing-a-model explains how to weigh the three.

*Solution 2.* Both existing settings are at risk. Claude Opus 5.6 can answer with a 400 error when a request uses forced tool use or sampling parameters. Prefill, where the request supplies the beginning of the assistant's reply, is a third setting that can do so, although this router does not use it.

*Solution 3.* No. Those three are examples, and other settings may also be rejected. The place to check is the migration guide's "Request requirements" part, at https://platform.claude.com/docs/en/models/opus-5-6/migration-guide#request-requirements. Claude can also survey the project without modifying it:

```text
/claude-api list what breaks moving to claude-opus-5-6. Don’t edit code.
```